**Q: I run marketing for a small team and need to decide next quarter's spend. Is there a worked example of using Claude for that?**

Yes. Claude Academy has a marketing use case called "Analyze campaign performance," rated at about 10 minutes in Claude. You give Claude your campaign performance data, and it identifies your best and worst performing channels and then makes specific budget reallocation recommendations for the next quarter. The example prompt covers three campaigns aimed at different customer segments, with Q3 impressions, clicks, conversions and spend across social, search and email. It asks which campaigns and channels are working, where to move budget for Q4, and which patterns across segments the marketer has missed.